Code exchange, in Linked billing, is a request from the product's back end to `auth.claude.com`. The back end sends the one-time code that the customer's browser delivered after approval. In return it gets two things: the connection ID, which identifies the link between the customer's Claude organization and the OAuth app, and OAuth tokens. Linked billing is part of Claude Platform OAuth, which is in beta, and lets customers pay for a product's Claude usage.